"From Code to Orchestration: Building with Claude in Amazon Bedrock" is the title of a session at Code with Claude in San Francisco. Its description presented it as a 45-minute session built around three tasks. Attendees would first stand up Claude Code in Amazon Bedrock. They would then use CLAUDE.md to teach Claude Code the conventions of their own team. The third task was to turn their everyday workflows into reusable agent skills.